**`/v1/models` additions in Anthropic Ruby SDK 1.77.0**

`/v1/models`, the Anthropic API's models endpoint, received lifecycle stage fields and a lifecycle stage filter in version 1.77.0 of the Anthropic Ruby SDK, released on 2026-10-07. The same version added a `line` field to model objects. It also extended model capabilities so that they cover support for web search and for code execution.